The Downside Case is an optional scenario in the datapack-builder skill, from the investment-banking plugin of Anthropic's financial-services repository, though it is recommended for LBO (leveraged buyout) analysis. It is a stress test based on industry cyclicality and company vulnerabilities. The case models a revenue decline reflecting recession risk or competitive pressure, assumes margin compression from volume deleverage and pricing pressure, tests covenant compliance and liquidity, and assesses downside protection.